`IChatClient` is an interface from Microsoft.Extensions.AI, and the official Anthropic C# SDK for the Claude API supports integration with it. The integration includes function invocation. It is offered in addition to the SDK's own route to tool use, which runs through the Messages API and has the beta `BetaToolRunner` for automatic tool execution loops.